**We run Claude for M365 through Amazon Bedrock. I've been telling people that signing out invalidates everything. Correct?**

No. The only credential that signing out of Claude for M365 asks to have revoked is the Claude account sign-in held by the task pane. Nothing else is revoked with the service that issued it. That leaves all of these unrevoked:

- connector tokens
- the tokens that Microsoft's sign-in library keeps
- Vertex AI, Amazon Bedrock, and Foundry sign-ins
- a gateway token or API key

Deleting and revoking are different things here. Signing out does delete the stored sign-in and the connector tokens from the storage the add-in is using, but that removal is local. It does not even delete the tokens kept by Microsoft's sign-in library.